**GoodMem plugin: example prompts**

The GoodMem listing in the Claude plugin marketplace suggests prompts to try once the plugin is installed and its credentials are configured:

- "Create an embedder using OpenAI text-embedding-3-small"
- "Create a memory space called 'project-docs' and ingest this file"
- "Search my memories for authentication error handling"
- "Write a Python RAG pipeline using the GoodMem SDK"

The first three ask for GoodMem operations directly, while the last asks Claude to generate code for retrieval-augmented generation (RAG).